**An agent in our self-hosted Claude Managed Agents deployment is misbehaving. Keycloak issues its tokens for our MCP server. If I switch it off there, is access gone instantly?**

Not necessarily. In a Keycloak realm set up to accept the deployment's workload authorization grants (the grants that the deployment signs), each agent and subagent has its own Keycloak user. Ask the deployment's operator which users are involved, and disable each one that the operator names.

A token that Keycloak issued before you disabled the user can work for 5 more minutes. The exception is an MCP server that introspects the token each time it is used, where that 5-minute delay doesn't apply. If your MCP server doesn't introspect every time, expect calls to keep succeeding for up to 5 minutes.